A finance student working through a bond valuation report sees a residual of plus 30 basis points and cannot remember whether a positive number is good or bad news for a buyer.

In the `/analyze-bond-rv` command of the LSEG Financial Analytics Plugin, the rule is explicit. The residual spread equals the bond's G-spread, computed against the risk-free yield curve at the bond's maturity, minus the credit curve spread at the matching maturity:

```
residual spread = bond G-spread - credit curve spread
```

A positive residual means the bond is cheap, and a negative residual means it is rich. Suppose the student's bond has a G-spread of 180bp and the credit curve shows 150bp at that maturity. The residual is +30bp, so the bond is cheap. Had the G-spread been 130bp, the residual would be -20bp and the bond would be rich.